**From a queued session to a running Vercel Sandbox**

When a managed-agent session is waiting in a self-hosted environment's work queue, something has to claim it and give it a place to run. In the claude-quickstarts Vercel demo, a claimed session is acked, a Vercel Sandbox is created for it, and `runner/runner.mjs` is uploaded and started detached. The trigger is Anthropic's `session.status_run_started` webhook, checked with `client.beta.webhooks.unwrap()` before the queue is drained. The Vercel Function that performs all of this is `api/webhook.ts`.